**`ANTHROPIC_API_KEY`, `apiKeyHelper` and `ANTHROPIC_AUTH_TOKEN`: features they disable in Claude Code**

Setting `ANTHROPIC_API_KEY`, `apiKeyHelper` or `ANTHROPIC_AUTH_TOKEN` took on a new effect in Claude Code 2.1.139 (May 11, 2026). With any one of them set, four features were disabled: Remote Control, `/schedule`, claude.ai MCP connectors, and notification preferences. Having a Claude.ai login as well did not change the result. The way to use those features was to unset the API key.